**A colleague runs `computer_20251124` with Haiku 5.5 on AWS. How?**

*I was told Claude Haiku 5.5 does computer use through a toolset, yet a teammate's Bedrock code declares `computer_20251124`. Is her code wrong?*

Her code is valid on that platform. Amazon Bedrock gives Claude Haiku 5.5 two routes to computer use. One is the `computer_toolset_20260801` toolset. The other is the `computer_20251124` tool, which is sent together with the `computer-use-2025-11-24` beta header. Check that her requests include that header, and treat the option as specific to Amazon Bedrock. Also watch the dates in the names: `computer_20250124`, the tool that Claude Haiku 4.5 uses, looks almost identical but is a different version, and a Claude Haiku 5.5 request that declares it returns a 400 error.